The newsletter editor for a pharmacists' study group is writing a short note on a Claude add-on for members with licensing-board questions. She wants to list exactly which tools it gives Claude, spelled correctly.

The add-on is BoardWise, a read-only educational MCP server on the Claude marketplace, and its listing shows four tools:

```
get_board_guidance
get_response_letter_guidance
find_relevant_guide
get_resources
```

Three of the names begin with `get_` and one begins with `find_`. The listing separately says that Claude can use BoardWise to look up jurisdiction-specific response deadlines, generate structured outlines for response letters, search BoardWise's library of educational guides, and surface curated resources. Her note can name the four tools, summarize those uses, and repeat the listing's condition that all responses are general educational information, not legal advice.